**Q: Does Claude Desktop read my `~/.ssh/config` for SSH remote sessions? My host entry uses `ProxyJump` and Kerberos, and I'd hate to set all that up twice.**

It does. Claude Desktop applies the host's entry from your `~/.ssh/config`. When the app connects through the device's OpenSSH client, which is the default on macOS and Linux, the `ssh` program reads that entry directly, so `ProxyJump`, certificate host keys and GSSAPI (Kerberos) authentication take effect. One limit stays in place: the app connects only to the resolved hostname that passed the `sshHostAllowlist` setting, so your entry can't steer it past that check. The app's other option, its built-in SSH client, applies a shorter list of settings and doesn't support `ProxyJump`.